# Decision guide: `tasks/get`, `tasks/result` or `tasks/list` in SEP-1686

SEP-1686 is a Model Context Protocol (MCP) proposal created 2025-10-20. It preserves the experimental tasks feature of the `2025-11-25` specification as a historical record, without later protocol changes. A task there is a durable state machine that wraps a request and holds information about its execution state. It exists so that the requestor, the party that sent the request, can poll and can collect the result later. Three methods cover three different questions.

**"What state is this task in?"** Send `tasks/get` with the `taskId` in `params`. The example reply in the proposal contains the `taskId`, a `keepAlive` of 30000, a `pollFrequency` of 5000 and a `status` of `"submitted"`.

**"The task has completed. What did it produce?"** Send `tasks/result`, which also takes `taskId` in `params`. Its example reply includes these fields:

```json
"content": [
  {
    "type": "text",
    "text": "Current weather in New York:\nTemperature: 72°F\nConditions: Partly cloudy"
  }
],
"isError": false
```

**"Which tasks are there?"** Send `tasks/list`. The operation is paginated, and `cursor` is an optional parameter:

```json
{
  "jsonrpc": "2.0",
  "id": 5,
  "method": "tasks/list",
  "params": {
    "cursor": "optional-cursor-value"
  }
}
```

The example reply has a `tasks` array and a `nextCursor`. Each entry shows `taskId`, `status` and `keepAlive`, and the entry whose status is `working` also shows `pollFrequency`.

Polling one known task therefore calls for `tasks/get`, deferred retrieval of a completed task's output calls for `tasks/result`, and a view across several tasks calls for `tasks/list`.